**Q: What does the happy path look like for a permitted custom tool call?**

Just getting started with Claude Managed Agents in TypeScript! The stream gave me an `agent.custom_tool_use` event, and its `evaluated_permission` reads `"allow"`. Does the server execute my tool, or do I?

**A:** In a hand-written loop, your client executes it. Pass `event.name` and `event.input` to your own dispatcher (here `callTool`, a function you write), and send its output back as a text block in a `user.custom_tool_result`:

```typescript
await client.beta.sessions.events.send(session.id, {
  events: [
    {
      type: "user.custom_tool_result",
      custom_tool_use_id: event.id,
      content: [{ type: "text", text: await callTool(event.name, event.input) }],
    },
  ],
});
```

That one send completes the allow branch. A `user.tool_confirmation` belongs to the `"ask"` branch, where a decision is still needed.